**Pulling session transcripts via the Compliance API: which permission?**

*New to this. I need to fetch session transcripts and chat messages from our Claude Enterprise organization. Anything I should know before asking for a key?*

Ask for a Compliance Access Key with the `read:compliance_user_data` scope. It is the scope that reads user chats, messages, files, projects, session metadata and transcripts, and user preferences.

Know how broad it is before you request it. A key with this scope can read every chat, file, project, and session transcript in every organization that the key covers, and that includes content the primary owner has never seen. For a parent-organization key, the coverage is every organization under the parent. Store the secret in a secrets manager, never in source control or SIEM forwarder configuration.